**Q: For competitive mapping I just list companies selling the same thing we plan to sell. That covers it, right?**

That covers one tier out of four. The exercise in Anthropic's Founder's Playbook asks Claude to map the competitive landscape into direct competitors, indirect competitors, potential acquirers, and adjacent players who could move into your space. A list of companies with a similar product leaves out the last three groups. The exercise also has a second step after the map is drawn. You ask Claude to argue why each tier is a genuine threat to your success, and the guide specifies "not just the version of the threat that's easiest to dismiss."